For an operation that runs a long time over the Model Context Protocol (MCP), the 2026-07-28 specification names an option that executes it asynchronously, with durable handles, polling and input supplied mid-flight. This functionality sits outside the core protocol and must be opted into, with the client and the server each supporting it explicitly. It is the MCP extension called Tasks.